**`$.ui.notify` and `Button` children for Claude Code mods**

`$.ui.notify` is available to Claude Code mods for raising a native notification. It goes through the user's own notification setting and says which channel sent the notification. `Button`, a mod's pressable element, can take children, which may be strings and `Text`; a row of a list can therefore be a single pressable with a chip or a dim detail inside it. Both additions came in Claude Code 2.1.295 on October 8, 2026.